Control over Claude's access to a user's tasks and day plans rests with the user at two points. The user first approves what access Claude gets, as part of an OAuth sign-in, and can later disconnect it at any time from the workspace's Settings. This is how sign-in works for Taskaid, the task management and day planning workspace offered as a connector in the Claude marketplace.